Agent view is a Claude Code feature, in research preview, for managing sessions that run in the background. It supports three actions: dispatching sessions, watching their state, and attaching to a session when it needs you. The command `claude agents` opens it, and everything appears on one screen.